**How many tools come with the Sumo Logic plugin for Claude, and how are they organized?**

Its Claude marketplace listing shows 20 tools. Nineteen of them are grouped by a prefix, which is the part of the name before the triple underscore, as in `log-search___runLogSearch`. There are six prefixes: `alerts` with two tools, `dashboards` with four, `discovery` with three, `insights` with five, `log-search` with one, and `rules` with four. The twentieth tool, `x_amz_bedrock_agentcore_search`, falls under none of those six prefixes and comes last in the list.